# The session as backend: the road trip planner quickstart

The road trip planner, found at `managed-agents/roadtrip-planner` in Anthropic's `anthropics/claude-quickstarts` GitHub repository, is a Next.js chat in which an agent plans road trips around any US national park. It sits directly on a Claude Managed Agents session. Managed Agents are agents that Anthropic runs for you, with server-side sessions, sandboxed tools and an event stream for your app to consume. Four API features appear on one screen: live streaming with `event_deltas`, vault credential injection with `injection_location`, per-session overrides with `agent_with_overrides`, and plan review between two agents through a `multiagent` coordinator.

The app has neither a chat framework nor a database. The session's event log serves as the message list, so the transcript is simply `GET /v1/sessions/{id}/events`. Live tokens come from the session's server-sent events (SSE) tail. The browser holds a single httpOnly cookie with the session id, and the only server code in the streaming path is a thin proxy whose job is to keep the API key out of the browser.

Outgoing messages go to `POST /api/chat`, which calls `sessions.events.send(user.message)`. For incoming events, the browser opens one EventSource to `GET /api/stream`, implemented in `src/app/api/stream/route.ts`, which proxies this request:

```
GET /v1/sessions/{id}/events/stream?event_deltas[]=agent.message&event_deltas[]=agent.thinking
```

The `event_deltas[]` parameters ask the stream to interleave previews with the buffered event log. An `agent.message` preview delivers the reply token by token, and an `agent.thinking` preview fires as soon as extended thinking begins. Since tool calls, results, retries and usage travel on that stream too, the interface can draw the entire turn as it unfolds. The quickstart's README describes the same chat without previews as "seconds of blank, then a paragraph."